**The rows with no project in a report by `claude_project_id`**

The rows with no project in a Claude Platform usage or cost report (beta header `analytics-usage-cost-2026-08-24`) hold usage that had no project when it occurred. For usage from December 15, 2026 (UTC) onward, it stays there. Earlier unassigned usage can instead be listed under the project that its session had when the data was last calculated, provided that project's ID begins with `claude_proj_`. When the ID has any other prefix, the older usage is in the no-project rows as well.